The progress template in the `build-mcp-app` skill (`mcp-server-dev` plugin) is a bar for long-running jobs. It updates through `app.ontoolresult`, which fires when the job completes. Intermediate updates arrive via the same handler if the server streams them. The handler reads a state with `progress`, `total`, an optional `message` and `done`, sets the bar's width from `progress / total`, and shows "Complete" when `done` is set.

```javascript
app.ontoolresult = ({ content }) => {
  const state = JSON.parse(content[0].text);
  if (state.progress !== undefined) {
    label.textContent = state.message ?? `${state.progress}/${state.total}`;
    fill.style.width = `${(state.progress / state.total) * 100}%`;
  }
  if (state.done) {
    label.textContent = "Complete";
    fill.style.width = "100%";
  }
};
```